`com.anthropic.models.messages.DocumentBlockParam` is the Claude Java SDK class that models PDF input for the Claude API. Its builder takes the PDF through `.source(...)`. When the file's contents are already encoded as base64 text, that source is a `Base64PdfSource`, and the encoded string goes into its `.data(...)` call.

```java
import com.anthropic.models.messages.DocumentBlockParam;

DocumentBlockParam doc = DocumentBlockParam.builder()
    .source(Base64PdfSource.builder().data(base64String).build())
    .title("My Document")
    .build();
```

Here `base64String` holds the encoded PDF. The `.title(...)` call is optional, so the same chain without it still builds a document block.